Among the logins in a mobile game studio's Claude Tag Bundle, one stood out. Its `auth.type` was `oauth2_authorization_code`, and the studio's renaming script failed on it every time with `400` and `credential_read_only`.

The Claude Tag API (beta, for Claude Enterprise organizations only) can add four credential types: `bearer`, `basic`, `gcp_service_account_key` and `oauth2_jwt_bearer`. A credential whose `auth.type` is anything else is read-only, which means the API can read it but can't update or delete it. `oauth2_authorization_code` is one example of such a type, and `aws_sigv4` is another.

The studio's developer leaves this credential out of the script by skipping anything whose `read_only` field is `true`, and a person renames it in claude.ai. Type is only one cause, so testing `read_only` is more reliable than testing `auth.type` against the four names.